A newsroom tools team has an editing agent that hands pieces of work, such as fact checks and headline drafts, to other agents. They built it on Anthropic's hosted Managed Agents service and are now moving it to a self-hosted Claude Managed Agents server that a separate operations group runs. They want to know whether the handoffs could behave differently.

Handing work to other agents is multiagent orchestration, and the hosted service's examples for it apply to a self-hosted server. One difference matters: the server's own settings can limit dynamic workflows in multiagent orchestration, or turn them off completely.

If the editing agent relies on dynamic workflows, the team should ask the operations group how those settings are configured before the move, since the server may restrict them or have them off.